Which signed statement should an inclusion proof from the beta Access Transparency log be verified against? The one delivered in the same Compliance API response from `GET /v1/compliance/transparency_log/inclusion`. That JSON always has the `type` value `transparency_log_inclusion_proof` and echoes the position you asked about as `leaf_index`. It also embeds the log's most recent signed commitment to its entries, which is where you read the tree size. The string field holding that commitment is `checkpoint`.